`open_runs` is a plain Python dict that lets a Claude Managed Agents (beta) client test whether workflow work is done. It maps the ID of each workflow run (an execution of an agent-written multi-agent program) to the run's name. Entries go in on creation and come out on ending, so an empty dict plus an `end_turn` idle ends the loop. `stream` is the session's open event stream. An idle caused by your own interrupt doesn't count as done.

```python
open_runs: dict[str, str] = {}

for event in stream:
    match event.type:
        case "workflow_run.created":
            open_runs[event.workflow_run_id] = event.name
        case "workflow_run.status_ended":
            open_runs.pop(event.workflow_run_id, event.workflow_run_id)
        case "session.status_idle":
            if event.stop_reason.type == "end_turn" and not open_runs:
                break
```